**Deleting a project thread from Recents**

**Recents** is one of the places outside the project from which a Cowork project thread can be deleted. Deleting there, or anywhere other than the thread's menu in the project, also deletes the files that Claude saved outside the user's folders. The app says so before it deletes them. Cowork projects have threads when the organization deploys Claude Desktop with its own model provider and has turned on the project coordinator.